`cleanupPeriodDays` is the Claude Code setting for how many days a computer keeps local session data. An organization using the Claude Enterprise HIPAA configuration should set it to the number of days its records policy allows, so every computer deletes old session data after the same period. The recommended sample uses 30:

```json
{
  "cleanupPeriodDays": 30
}
```

The HIPAA configuration doesn't limit this key, so a developer can raise it in their own settings. Once the key is set in managed settings, Claude Code ignores the developer's value.